Marketing, Revenue Cloud, and B2B Commerce are the three areas that received new skills in a Claude plugin whose earlier skills were for sales and were built by Salesforce. The additions extend that sales set rather than replace it. They arrived with the general availability release, on Team and Enterprise plans, of the plugin named Salesforce in Claude.